# Worked example: three Remove User calls and their outcomes

An administrator uses curl to remove members from an organization through the Claude API's Remove User endpoint, which belongs to the beta organization endpoints. Each attempt uses the same command, with `USER_ID` set to the ID of the member in question:

```bash
curl https://api.anthropic.com/v1/organizations/users/$USER_ID \
    -X DELETE \
    -H 'anthropic-version: 2026-10-21' \
    -H "Authorization: Bearer $ANTHROPIC_API_KEY"
```

Two headers go with the request. `Authorization` carries the API key after the word `Bearer`, taken from the `ANTHROPIC_API_KEY` variable. `anthropic-version` is set to `2026-10-21`; Remove User treats this string header as optional, so the endpoint does not require it.

**First outcome: status 200.** The body reports `"type": "user_deleted"` along with the member's ID, and the administrator marks the removal as done.

**Second outcome: status 409.** The administrator reads `error.details.error_code`, the place in the body where the endpoint names its own errors, and finds `concurrent_membership_change`. This is the code that Remove User pairs with 409.

**Third outcome: status 400.** The same field now contains `cannot_remove_last_member`, the code that Remove User pairs with 400.

In the second and third cases the administrator notes both the status and the code, because the endpoint can also return the Claude API's general HTTP errors, and the code in the body is what identifies an endpoint-specific failure.